`data` is the array of results in a response from the Claude API's beta endpoint `GET /v1/organizations/analytics/usage`. Its elements are `BetaAnalyticsUsageItem` rows, arranged as `order_by` and `order` specify. There is one row for each combination of the `group_by[]` dimensions with usage in the range, and one per time bucket as well when `time_bucket_width` is set. With neither parameter, a single row comes back. Every row has a `group` object with the dimension values, and a field in it is populated only when `group_by[]` includes that dimension.

```
GET /v1/organizations/analytics/usage?starting_at=2026-03-01T00:00:00Z&group_by[]=model&order_by=total_tokens&order=desc
```